**Q: I've got the base URL and token set for our LLM gateway. Claude Code has other gateway options too. Should I turn them on to be thorough?**

Leave them alone unless one of two conditions holds: your administrator named the setting, or your network restricts egress (outbound traffic). The base URL and the credential are what every connection to a gateway, the proxy between Claude Code and the model provider, requires. Certain gateways need more, for example:

- a custom header
- a credential helper
- model discovery
- a provider-format base URL
- turning off traffic that goes outside the gateway path

If neither condition applies to you, `ANTHROPIC_BASE_URL` and your credential are the settings to configure.